**Transaction tools in the Navan plugin for Claude: admin, manager and user compared**

The marketplace listing for the Navan plugin for Claude says that users can act on expenses in three ways: by approving them, rejecting them or requesting more info. Its tool list includes transaction tools under three prefixes, `expense___admin_`, `expense___manager_` and `expense___user_`, and the table sets these side by side by the name that follows the prefix.

| Name after the prefix | Admin | Manager | User |
|---|---|---|---|
| `searchTransactions` | `expense___admin_searchTransactions` | `expense___manager_searchTransactions` | not listed |
| `getTransactionDetails` | `expense___admin_getTransactionDetails` | `expense___manager_getTransactionDetails` | not listed |
| `updateTransaction` | `expense___admin_updateTransaction` | `expense___manager_updateTransaction` | not listed |
| `getTransactionActivity` | `expense___admin_getTransactionActivity` | not listed | not listed |
| `getTransactionReceiptDownloadUrl` | `expense___admin_getTransactionReceiptDownloadUrl` | not listed | not listed |
| `getTransactionReceiptOcr` | `expense___admin_getTransactionReceiptOcr` | not listed | not listed |
| `attachReceiptToTransaction` | not listed | not listed | `expense___user_attachReceiptToTransaction` |

All three manager tools have an admin counterpart with the same ending: search, details and update each appear twice in the Navan list. The admin group adds three transaction tools that have no manager version in the listing, one named for transaction activity and two named for receipts.

Receipts are split between two prefixes. The tools named for a receipt's download URL and its OCR carry the admin prefix, while the tool named for attaching a receipt to a transaction carries the user prefix. That tool, `expense___user_attachReceiptToTransaction`, is the only `expense___user_` name that the Navan listing shows, and it has no admin or manager equivalent there.